Claude can turn a digitized recipe into a cooking lesson by explaining the reasoning and science behind its steps. After the recipe card is made, the user continues the same conversation with a follow-up prompt. Examples include asking why the order of adding vegetables matters in a sofrito base, or what happens chemically when the rice is browned first. Claude's explanations help the cook understand what is going on in the pan.